Managed Agents does not leave a Claude 4.5 model without thinking, even though it lists extended thinking as not available. For these models it enables manual thinking by itself, meaning that Claude reasons against a token budget. That budget is fixed, and the developer has no way to increase or reduce it. The `budget_tokens` parameter, which chooses such a budget on the Messages API, cannot be set here. A developer looking for a thinking control in Managed Agents uses effort instead.